Errors about missing files appear as soon as an architecture studio's drawing-notes assistant is used on a Unix system. The files exist. The instructions, typed on an office PC, point Claude to `scripts\helper.py` and `reference\guide.md`.

Those instructions form an Agent Skill: a `SKILL.md` file that refers Claude to bundled scripts and reference documents. Windows-style backslash paths are an anti-pattern in Agent Skills because they cause errors on Unix systems. Unix-style paths with forward slashes work across all platforms.

The developer replaces each backslash:

```markdown
Run `scripts/helper.py` to tidy the notes.
See `reference/guide.md` for the studio's conventions.
```

The rule has no exception for Windows authors. Forward slashes should always be used in a Skill's file paths, even when the Skill is written on Windows.